Grace manages a customer support team, and a new agent starts next Monday. Last time someone joined, his logins were missing for two days and nobody had been picked to show him around. She wants a plan that covers those gaps. The `/onboarding` slash command in Anthropic's HR Plugin, a people operations plugin for Cowork that also works in Claude Code, produces one:

```
/onboarding
```

Grace provides four details about the new hire: name, role, team and start date. The command then generates a comprehensive onboarding checklist, a first-week calendar, a tool access list and a buddy assignment template. The tool access list addresses the missing logins, and the buddy template addresses the question of who guides the newcomer. Without integrations she can describe her process herself; a connected HRIS and knowledge base supply templates.